A solutions consultant wants to share what she has learned from client work: a trick she saw behave a certain way once, a snippet from an employer's codebase, and an older call that still works. Which of these can go into the Zoom plugin's skills? The "Don't" list in that plugin's contributing guide, in anthropics/knowledge-work-plugins, rules on each. Contributors should not include unverified information or speculate about undocumented behavior, so the one-time trick stays out unless she can verify it. Proprietary code must not be copied without permission, which covers the employer's snippet. Outdated or deprecated APIs must not appear without a note saying so, so the older call needs that label if it is outdated. The list also warns against over-engineering examples.